A spreadsheet at a construction firm has a "which key?" column, and the developer filled every row about Claude's link to the site-planning server with "ours", since the firm manages its own encryption key.

For an MCP tunnel in Claude Enterprise with customer-managed encryption keys, the coverage is split:

| Data | Encrypted by |
| --- | --- |
| Tunnel names added while the key is active | The customer's key |
| Certificate authority (CA) certificates added while the key is active | The customer's key |
| Token names | Anthropic's key |
| Certificate fingerprints | Anthropic's key |
| Connector URLs | Anthropic's key |

Timing is part of the rule: the firm's key covers the names and CA certificates added while it is active. MCP requests and responses are a separate matter and follow the key coverage of the Claude product that sends them.